Olu looks after the servers for a university research lab. Their data flows into Better Stack, and he wants to see resource use for each machine and for each container without writing every query from scratch.

If his source shows Platform "Collector" in the source tool, it is a Better Stack Collector source, and the Better Stack plugin for Claude has a skill aimed at it: collector-queries. The plugin's marketplace listing says the skill provides "proven metrics queries" for these sources; "proven" is the listing's word. Among them are per-host `node_*` metrics, which fit Olu's view by machine, and per-container and per-service `container_resources_*` metrics, which fit his view by container. Checking the Platform value first tells him whether the skill matches his source.